A Claude Code plugin packed as a `.zip` archive can be loaded in two ways that arrived in consecutive releases. When the archive lives at a URL, Claude Code can fetch it for the current session, using the `--plugin-url <url>` flag added in 2.1.129. One release earlier, in 2.1.128, zipped plugins became acceptable alongside directories as the argument to `--plugin-dir`.